**Reported Outcomes Compared with Plans in the LG CNS Case Study**

Anthropic's customer story about LG CNS contains two kinds of statement: what had already changed for customers, and what the company expected to do next. Both concern LG CNS Build Factory, the turn-key service, powered by Claude Code, through which LG Group's IT services arm modernizes legacy enterprise systems. "Harness" below means the orchestration layer that LG CNS engineers built around Claude Code for testing, verification, quality management, and related stages.

| Statement | Status | Whose claim |
|---|---|---|
| Long-deferred migrations are now realistic options, a change that matters more to customers than speed | Reported outcome | The case study |
| Customers came to realize that such projects can be done | Reported reaction | Hyosup Bae |
| Build Factory is to become a rigorous, verifiable modernization discipline | Plan | LG CNS |
| Model and harness compound as both improve | Team view and forecast | LG CNS team and Bae |

On the outcome side, migrations once treated as open-ended risks are now discussed as transformation roadmaps that can be executed. Bae, who is Director and Head of Build Center at LG CNS, said: "The most memorable customer reaction has been the realization that this is now possible."

The forward-looking side rests on three intended investments: a self-improving harness, automated quality measurement against golden datasets, and deterministic validation through decision-making. Bae tied future results to progress in both layers at once: "The model gets more capable, the harness becomes more sophisticated, and as the two evolve together, the quality and scale of modernization outcomes we can deliver to customers will continue to improve."